**Ordering instructions in a skill for long Claude Code sessions**

Instructions near the end of a large skill file can be lost once Claude Code summarizes a long conversation. Skills that were invoked come back afterward, but each must fit a per-skill token cap, and anything too long is cut with the beginning preserved. A separate total budget removes the earliest-invoked skills first when it is exceeded. For this reason, skill authors should place their key instructions at the top of `SKILL.md`.